A freelance developer inherits a client's app for remote music lessons. The client says only that calls do not work, and the client runs several versions of the app. Before reading any code, she needs to know which version is meant and how its screens were built.

The Zoom plugin's Video SDK triage intake, a reference in that Claude plugin, makes this its first step. It asks which platform is in use, from these seven: `web`, `react-native`, `flutter`, `ios`, `android`, `windows` or `linux`.

It then asks which of two UI approaches the app takes. One is the UI Toolkit, the package `@zoom/videosdk-zoom-ui-toolkit`. The other is a custom UI, built on direct SDK APIs. Her first reply to the client therefore asks for one platform from the list and one UI approach.